**I'm scripting a diff between eligibility list versions that offboards any customer who disappears from the new one. Good idea?**

Drop the offboarding step. For Enterprise Frontier Safeguards (EFS), a customer who was eligible when you first served them with EFS stays eligible after coming off the eligibility list, unless Anthropic tells you otherwise. The newest version of the list is for customers you haven't marked as eligible yet, so keep checking for new versions and use the latest one for those unmarked customers.

Approval is tracked separately. Anthropic can withdraw a customer's approval, and you watch for that by retrieving each customer's user profile on a schedule and reading `programs.efs` (`Programs.Efs` in C# and Go).